The prompt on Yusuf's phone said to reply `yes mqrtx`. His thumb slipped and he sent `yes mqrty`. No error came back, and the deployment script he was supervising in Claude Code didn't move.

His bridge is a channel, an MCP server connecting chat to a Claude Code session, and permission relay is the feature that lets him answer tool approvals remotely. The reply had a valid shape, so the server emitted a `notifications/claude/channel/permission` verdict. Claude Code applies a verdict only if its `request_id` matches an open request. When it finds no open request with that ID, it drops the verdict silently and the local terminal dialog stays open.

Yusuf can reply with the exact ID from the relayed prompt, which is the only place it appears, or answer at the terminal. Channels are a research preview, and Team and Enterprise organizations must enable them explicitly.